**Annotated code: holding back tool calls until a Claude API stream ends**

An agent on `claude-haiku-5-5` streams responses from the Claude Messages API and runs the tools that Claude requests in `tool_use` blocks. Running a tool as soon as its block is complete is unsafe, because a refusal (`stop_reason: "refusal"`) can come after a finished `tool_use` block. When it does, it takes the place of `stop_reason: "tool_use"`, and the tool call must not run.

A stream delivers the verdict in the `message_delta` event. That event's `delta` carries both `stop_reason` and `stop_details`, the object that describes a refusal. This Python function takes the parsed `message_delta` event as a dict, along with the content blocks the agent has buffered.

```python
def settle(message_delta, buffered_blocks):
    delta = message_delta["delta"]
    if delta["stop_reason"] == "refusal":
        return [], delta["stop_details"]   # nothing is kept, no tool runs
    return buffered_blocks, None
```

The empty list covers both moments at which a refusal can arrive:

- **Before any output.** `content` is empty, so the agent has nothing to keep.
- **Partway through.** `content` holds whatever blocks were produced before the refusal. They are incomplete and get discarded, including any tool call that looks finished.

If the agent tracks its own usage against rate limits, it should count the request in either case. An early refusal with no content counts against rate limits, and so does one that interrupts the output.